Dashboard charts have stopped loading for Safari 16 users, and Marcus, a support lead, needs to tell customers publicly. On the same afternoon he wants a short page answering a question that arrives daily.

Both pages have a set first line in the `/kb-article` skill of the customer-support plugin, published in Anthropic's knowledge-work-plugins repository. The skill has each knowledge base article open by restating the problem or task in plain language. For a known issue article, the opening is "Some users are experiencing [symptom]. Here's what we know and how to work around it." For an FAQ article, it is "[Question in the customer's words]? Here's the answer." Marcus fills the charts symptom into the first pattern and puts the daily question, phrased as customers ask it, into the second.